**New to managing this app. How do I push my own settings to Claude Duet for Mac, things like update behavior?**

Deploy a second configuration profile whose preference domain is `com.anthropic.aibo.macOS`. Claude Duet for Mac already follows the computer use, folder, and organization limits in Claude Desktop's configuration profile, and the second profile is how an admin applies other settings. It uses the same key names as Claude Desktop's profile. Keys you can use include `forceLoginOrgUUID`, `disableMultiAccount`, `disableAutoUpdates`, and `computerUseEnabled`. For update behavior, `disableAutoUpdates` is the relevant one. A value counts only when the profile enforces it, so make sure each key you set is enforced.